**No setup container here, just openssl. What exactly do I type to reissue the MCP tunnel server certificate, and does anything get re-uploaded to the Console?**

The CA you registered in the Claude Console doesn't change. For a manual Docker Compose install of MCP tunnels on Claude Platform (research preview), you sign a new server certificate with that existing CA and overwrite `data/tls.crt`. From `mcp-tunnel/`, setting `TUNNEL_DOMAIN` first if the shell is fresh:

```bash
export TUNNEL_DOMAIN=YOUR_TUNNEL_DOMAIN_HERE
openssl req -new -key data/tls.key -out /tmp/server.csr \
  -subj "/CN=${TUNNEL_DOMAIN}"
openssl x509 -req -in /tmp/server.csr \
  -CA data/ca.crt -CAkey data/ca.key -CAcreateserial \
  -out data/tls.crt -days 90 \
  -extfile data/tls.ext
```

The first `openssl` command builds a signing request from your current key, and the second signs it for 90 days.